A connection to `api.pagespool.com` comes from a component named Pagespool for KiCad. It is one of a pair, and its companion is called `kicad-checks`. Together these two items make up the included contents of a plugin in the Claude marketplace on claude.com for checking KiCad boards and schematics, namely PCB Checker for KiCad.